# Worked example: setting a version floor for two Ruby programs

A platform team keeps two programs in one repository, sharing one version of the Anthropic Ruby SDK. What is the lowest version that serves both?

**Program A** calls Claude through Amazon Bedrock. It must count tokens on the Bedrock client and pass `proxy` and `stream_idle_timeout` to its client.

- Token counting reached the Bedrock client in 2.22.0 (2026-12-16), the release that also added IAM user and root user caller types for Bedrock.
- Cloud clients started accepting `proxy`, `stream_idle_timeout` and `webhook_key` in 2.23.0 (2026-12-18).
- Floor for A: 2.23.0.

**Program B** builds a monthly dashboard from the usage and cost reports and from analytics.

- Chat and session tags in the reports, and Claude Meetings in the product filter, date from 2.21.0 (2026-12-14).
- Plugin IDs in organization plugin analytics date from 2.22.0.
- Claude Science in the product filter came in 2.23.0.
- Connector file upload and download counts in user analytics, and each user's tagged request count in the analytics users report, also came in 2.23.0.
- Floor for B: 2.23.0.

**Result.** Both programs need 2.23.0.

**Variation.** Suppose A drops the two connection options, and B drops Claude Science, the connector counts and the tagged request counts. The remaining newest needs are Bedrock token counting and plugin IDs, which lowers the floor to 2.22.0.